**2607:6bc0::/48**

`2607:6bc0::/48` is the single IPv6 range on Anthropic's list of IP addresses. It is an inbound range: your network opens connections to it in order to reach the Claude API, Claude Console and claude.ai. API requests on Claude Platform on AWS or on Claude Models on Google Cloud (Anthropic managed) are not covered by it. The outbound ranges that Anthropic lists, from which it connects to your systems, are both IPv4: `160.79.104.0/21` and `153.61.208.0/20`.